The team behind a warehouse alerting service wrote a helper that assembles OAuth details for a new Slack connection, and they plan to reuse it when tokens change. For credentials in a Claude Managed Agents vault (the beta store for MCP server logins), the Anthropic Java SDK has separate classes for updates. `BetaManagedAgentsMcpOAuthUpdateParams` takes the place of `BetaManagedAgentsMcpOAuthCreateParams`, and `BetaManagedAgentsMcpOAuthRefreshUpdateParams` takes the place of `BetaManagedAgentsMcpOAuthRefreshParams`.

```java
var auth = BetaManagedAgentsMcpOAuthUpdateParams.builder()
    .accessToken(newToken)
    .expiresAt(newExpiry) // OffsetDateTime
    .refresh(BetaManagedAgentsMcpOAuthRefreshUpdateParams.builder()
        .refreshToken(newRefreshToken)
        .build())
    .build();

client.beta().vaults().credentials().update(credential.id(),
    CredentialUpdateParams.builder().vaultId(vault.id()).auth(auth).build());
```

This update carries the new access token, its expiry and the new refresh token. The team's second helper should return these update types.